**Which session token claims are safe to build on**

Verification code that depends on `account_email`, `organization_uuid` or `account_uuid` rests on claims kept only for backward compatibility, and they may disappear from Claude Code session tokens. The first is just a copy of `act.email` and goes missing along with it. Code for a self-hosted environment (public beta, Team and Enterprise plans) should also skip over unfamiliar claims, because tokens can carry extra ones. For identity, rely on the `ccr:*` namespace and on the RFC 8693 delegation chain in `act`.